**A blind spot when a plugin review is split**

A problem that is visible only by reading two files together can be missed if those files land in different parts of a split review, because each part gets its own separate judgment. Splitting happens for plugins above 1.5 MB of text, which go to Claude in as many as 40 parts, none over 1 MB. All files are covered at least once, each part repeats the file list plus the manifests, hooks and MCP configuration at their usual paths, and a pass requires all parts to pass. This is how scan-plugins, in anthropics/claude-plugins-community, handles large plugins.